A knitting-pattern helper built with the Anthropic Python SDK has received a finished summary from a worker thread. Its author isn't sure where the summary belongs in the message list or which role it should carry, and nearly pastes it in as a user message.

For background compaction (beta `compact-2026-09-04`, select models such as `claude-opus-5-6`), a small function does the job. It takes the history, the response to the compaction request, and the number of messages recorded when that request was sent:

```python
def swap_in(history, summary, sent):
    if summary.stop_reason == "compaction":
        history[:sent] = [{"role": "assistant", "content": summary.content}]
```

The compaction block, which holds the summary, returns as the content of an `assistant` message at the very front. The slice `history[:sent]` covers only the summarized messages, so later turns survive. With any other `stop_reason`, the function leaves the history untouched.